**Declining a spend increase from the command line, with no email sent**

To reject a member's ask for a higher usage credit cap and skip Anthropic's denial email, send a JSON body containing only `suppress_notification` set to `true`:

```bash
curl -X POST "https://api.anthropic.com/v1/organizations/spend_limit_increase_requests/slir_01AbCdEfGhIjKlMnOpQrSt/deny" \
-H "x-api-key: $ANTHROPIC_ADMIN_KEY" \
-H "content-type: application/json" \
-d '{"suppress_notification": true}'
```

Here `$ANTHROPIC_ADMIN_KEY` holds a key scoped `write:spend_limits`. The URL ends in `/deny`, the denial action of the Claude Enterprise Admin API, which Enterprise plans with usage credits turned on can use in public beta.